**`isLocalDevMcpEnabled` set to `false` on a console-configured device**

`isLocalDevMcpEnabled`, when set to `false` in a Claude Desktop managed profile that sets keys beyond app-behavior keys, limits the local (stdio) servers in the Enterprise Admin Console's managed MCP servers on a device using the console's configuration. The app starts such a server only if the profile's own `managedMcpServers` lists a local (stdio) server of the same name. When it does start the server, it uses the command, arguments, and environment from the profile. A managed profile is a macOS configuration profile, Windows registry policy, or Linux managed settings file.